Two developers maintain a school timetable planner and call the Claude API from setup scripts on several Linux machines. The machines were prepared on different days, and the pair want every one of them to carry exactly the same release of their command-line tool. So far they have been comparing machines by eye.

The `ant` CLI, the terminal tool for the Claude API, lets them name the release at install time. Available versions are on the GitHub releases page at github.com/anthropics/anthropic-cli/releases. They choose one and add its number to the curl install command. For version 2.24.0, the command is:

```bash
curl -fsSL https://platform.claude.com/install/ant.sh | sh -s 2.24.0
```

The difference from the ordinary install command is the ending, where `sh` becomes `sh -s 2.24.0`. Putting that line in the setup script gives each machine the chosen version, and `ant --version` checks the installation.